The order in which you try doesn't matter, because the conflict runs both ways. Before granting the Enterprise Frontier Safeguards (EFS) beta on Claude Platform on AWS, Anthropic needs a record that your organization processes no protected health information (PHI). Once that record exists, one setting is closed to the organization. An organization that turned the same setting on first is unable to get EFS at all. That setting is HIPAA readiness.